The Zoom plugin's Android Video SDK skill lists four prerequisites for building with Zoom's Video SDK on Android:

- Android Studio with a supported Gradle/AGP stack
- The Video SDK Android package, `mobilertc.aar`
- A backend token endpoint for Video SDK JWT generation
- A camera/microphone permissions flow with runtime handling

The token endpoint is the server-side item on the list, since the skill says that Video SDK session authentication is token-based and server-generated.